Some Claude Code tasks take many turns, and prompting Claude again after every one of them is tedious. You can state the finish line once and have a model test it after each turn instead. As long as that model finds the condition unmet, Claude starts the next turn by itself and does not hand control back to you. The Claude Code command that sets such a completion condition is `/goal`.